When a customer gets an off-topic reply, Samir can't tell where things went wrong, because his ticketing feature goes from message to answer in one call. He maintains support tooling for an online bookstore and wants to see what happens in the middle.

A workflow on Claude Platform gives him that view. In a workflow, his code sends several requests to Claude in an order written ahead of time, and each step is its own request. He can log a step, grade it, and check it before the next one runs.

Suppose the first request sorts each ticket as refund, technical question, or general question. Samir's code checks that the answer is one of those three kinds before it sends the second request. Any other answer goes to a person instead of continuing to the reply step.